XML-based communication is how the Claude Cookbook's Python implementation of the orchestrator-workers pattern (December 19, 2024) coordinates its models. The orchestrator, the LLM that plans the work, writes structured subtask descriptions in XML for the worker LLMs that carry them out, and this structure is meant to make responses parse reliably. The approach has a known weakness: XML parsing can fail if a model doesn't follow the format exactly. The recipe suggests considering JSON as an alternative.